Creating an estimate, retrieving a customer record, updating an invoice or managing expenses and payments are all tasks within the scope of one Claude marketplace plugin. That plugin is Zoho Invoice, whose MCP connector, by its listing's account, can create, retrieve, update and manage invoices, customers, estimates, expenses and payments.